In a wound-care device study, each patient either reaches treatment success at six months or does not. The company's regulatory associate needs to explain the planned headcount for this yes-or-no outcome, known as a binary endpoint. Anthropic's clinical-trial-protocol skill gives Section 9.2 a dedicated list for it.

The protocol states the expected proportion in the control group (P1) and in the treatment group (P2), each based on similar trials, with 2-3 cited for P1. It then calculates and states the absolute difference, P2 − P1. The test is either a chi-square test or Fisher's exact test. Two-sided alpha is typically 0.05 and power is typically 80%. The allocation ratio is given as 1:1 or another specified ratio, followed by the sample size per arm and the total for both arms.